FORMS.md is the file in Anthropic's pdf skill, from the GitHub repository anthropics/skills, that holds the instructions for filling PDF forms. The skill's main file, SKILL.md, tells Claude: "If you need to fill out a PDF form, follow the instructions in FORMS.md". Its Quick Reference table names pdf-lib or pypdf as the tool for the task and refers to FORMS.md in place of a command.